Step three of fine-tuning Claude for legal summarization is the retraining itself. The full sequence runs: identify errors, curate a dataset, perform fine-tuning, improve iteratively. During the third step the model is retrained on the dataset you curated, and its weights and parameters are adjusted. The purpose is a closer fit to the specific requirements of your legal domain and better summaries by your standards. Claude can currently be fine-tuned only through Amazon Bedrock.